When people at Ramp ask for the same kind of thing, or build it independently of each other, the platform team steps in and makes a solid version of it. That team also works from its own vision of what will be needed once the model gets smarter. Austin Ray, a Staff Software Engineer at Ramp, told Boris Cherny in Anthropic's Office Hours series that the company's agent platforms come from these two forces combined, and he called the first of them "desire paths."